**Customer-owned storage in Enterprise Frontier Safeguards**

Enterprise Frontier Safeguards (EFS) is a beta offering on Claude Platform. An organization uses it under its agreement with Anthropic, such as the Internal use only terms, the Commercial Terms of Service, and the Service Specific Terms. One of its features, customer-owned storage, places a workspace's Sealed Safety Data in a bucket that lives in the customer's own cloud account. Amazon S3 is one place where that bucket can be created.

The feature depends on the organization having access to EFS. Access is visible in the Claude Console: the Programs page, at platform.claude.com/settings/programs, lists EFS with a **Configure** button for organizations that have it.

Two objects are easy to confuse. The bucket is a cloud resource that the customer creates in its own account. An External Storage, the term that the Admin API uses, is Anthropic's record of that bucket. An API request about an External Storage therefore concerns the record that Anthropic keeps, and the name should not be read as another word for the bucket.

For an Amazon S3 bucket there are two routes to a working setup, the Claude Console and the Admin API. The Admin API can register a bucket, check it, and attach it, which helps a team that scripts its setup or looks after many workspaces. That route covers most steps but not all of them, since the setup file comes from the Claude Console in either case.